"Can I look at just this one account's entry in the workspace, without pulling the whole list?" asks Dana, a support engineer at an online tutoring service who is chasing a ticket about a single service account. In the Claude API, Get Service Account Workspace Member does that. Its path names both the workspace and the service account:

```
GET /v1/organizations/workspaces/{workspace_id}/service_accounts/{service_account_id}
```

Dana substitutes the two IDs for `{workspace_id}` and `{service_account_id}`. The trailing service account ID distinguishes this call from List Service Account Workspace Members, whose path ends at `service_accounts`. The request must carry an OAuth access token with the `org:admin` scope, and Admin API keys are not accepted. She can get the token from `ant auth login --scope org:admin` or from a workload identity federation rule.